A developer of a translation tool passes credentials and a few settings on one call only. That reply stops early, and later a connection drops mid-stream. She needs to know when those one-off values carry over and when they are gone.

On a message thread (beta) in the Anthropic Go SDK, a resume continues a turn that stopped early; it needs the `resumption-2026-10-08` beta and `Resumption` enabled. A resume reuses the params of the call that stopped, credentials included, for that request only. She must pass per-call values again after any failed call or broken stream, and also when she passes a token or disables resumption. Request options and `FallbackCreditToken` are not reused by a resume at all.